`requests` is a number-or-null field in the rows of `GET /v1/organizations/analytics/usage_report`, the legacy Claude API token usage report available to Claude Enterprise organizations with a `read:analytics` API key. It normally counts the API requests within the row's scope. Sandbox and code-execution events are the exception: for them the field counts execution spans rather than HTTP requests, and such rows surface with `product: null`.